The linked accounts page, https://portal.anthropic.com/linked-accounts, is where a cloud account link starts in Anthropic's Verification Portal. Click **Link account**, select the cloud, enter the account's ID, and click **Next**. The ID depends on the cloud:

- **AWS:** the 12-digit account ID, followed by an answer to **Which kind of AWS account is this?**
- **Google Cloud:** the project ID, not the project number
- **Microsoft Azure:** the subscription ID and the directory (tenant) ID